**Questions and answers: daily artifact creation by format in the Claude API**

*Which Claude API call shows an organization's artifact creation for a day?*
The call is named Get Artifact Activity. It belongs to the organization analytics part of the Claude API and is documented on Anthropic's Artifacts page at platform.claude.com.

*What are its method and path?*
A client sends an HTTP GET request to `/v1/organizations/analytics/artifacts`. Both `organizations` and `artifacts` are plural in the path, with `analytics` between them.

*What stretch of time does the result describe?*
The unit is the day. Get Artifact Activity returns activity for a given day.

*What kind of activity is reported?*
The endpoint covers artifact-creation activity, meaning the making of artifacts on the day in question.

*How is the result divided?*
It is broken out by MIME type, the standard kind of label that states what format a piece of content is in. Artifact creation in one format is therefore reported separately from creation in another.

*When is this the right endpoint to choose?*
It fits a question that combines a day, artifact creation and format. An analyst who asks, "Which MIME types did our artifact creation fall under on this day?" is asking for what `GET /v1/organizations/analytics/artifacts` returns.